**Q: Bearer token for Claude Enterprise user management over cURL, right?**

In a cURL request, the credential goes in the `x-api-key` header, and an `anthropic-version` header travels with it. The credential itself must be an Enterprise Admin API key, and it has to hold the scope (the permission granted to the key) that matches the call. Listing members is a member `GET`, so it needs `read:members`:

```bash
curl https://api.anthropic.com/v1/organizations/users \
  -H "x-api-key: $ANTHROPIC_API_KEY" \
  -H "anthropic-version: $ANTHROPIC_VERSION"
```

Here `ANTHROPIC_API_KEY` holds the Enterprise Admin API key and `ANTHROPIC_VERSION` is a shell variable that you set to your API version. A different request can need a different scope: deleting a group, for instance, requires `write:rbac_groups`.